A platform engineer at a logistics firm adds an internal shipment-tracking tool as a managed MCP server (a connector that administrators configure for users) in a third-party (3P) deployment of Claude Desktop. The firm's older identity provider publishes no discovery document, the metadata that lists its sign-in endpoints. Its sign-in flow also finishes on a different host from the one where it begins.

Claude Desktop v1.24012.0 (2026-07-21) added three fields to managed MCP servers in 3P deployments that cover this case:

- `oauth.authorizationUrl` and `oauth.tokenUrl` are for identity providers that do not serve a discovery document. The engineer enters the provider's authorization and token addresses directly.
- `oauth.additionalRedirectReferrerHosts` allows sign-in callbacks from hosts other than the authorization URL's host. The engineer names the second host there.